Priya, a product manager for a payments API, must explain how rival services throttle requests. She has thirty browser tabs open and a document of half-copied quotes.

A dynamic workflow in Claude Code can do the reading. It is a script that runs many subagents in the background, and in its research form it sends readers out across changelogs, issues and docs, then synthesizes what they bring back. Claude Code ships with one: `/deep-research`, a bundled workflow for investigating a question across many sources. Priya can run that, or describe something narrower and let Claude write it:

```text
use a workflow to research how our three competitors handle rate limiting: read their public docs and recent changelog entries in parallel, then compare the approaches
```

The custom prompt confines the reading to the material she names. Dynamic workflows are on all paid plans; Pro users activate them from the Dynamic workflows row in `/config`.